**I'm moving my Claude API requests to `code_execution_20260521`. I assume I have to rewrite `allowed_callers` on all my tools so the strings match?**

No rewrite is needed. The `allowed_callers` field, which lists the contexts that can call a tool in programmatic tool calling (Claude calling your tools from code in a code execution container), accepts both `"code_execution_20260120"` and `"code_execution_20260521"`. The two strings are interchangeable: a request that uses either code execution tool version satisfies tools that list either caller.

A tool defined with `"allowed_callers": ["code_execution_20260120"]` stays callable from code when the request declares the `code_execution_20260521` tool. The reverse pairing works too: a tool listing `"code_execution_20260521"` is satisfied by a request that declares `code_execution_20260120`.